**Measuring a prompt before sending it on Amazon Bedrock**

Priyanka's team calls Claude through Amazon Bedrock from a Ruby document pipeline. To judge whether a long input is too big, she divides its character count by a rough constant, and she does not trust the result.

Token counting replaces the estimate. Version 2.22.0 of the Anthropic Ruby SDK (2026-12-16) added support for token counting on the Bedrock client, the SDK client for Amazon Bedrock. Priyanka upgrades to 2.22.0 or later and gets the count through the same Bedrock client she already uses, dropping her character arithmetic.

The release held a second Bedrock change: it added IAM user and root user caller types for Amazon Bedrock. Any of her code that lists the known caller types should include those two after the upgrade.